Testing his recipe-planner widget in Claude, Rafael notices something odd. Most older copies grey out when a new one appears, but one copy keeps working buttons and a "Live" badge while newer ones arrive below it.

His widget is an MCP App using the supersession pattern, in which copies share a server-minted election key over a `BroadcastChannel` and older ones disable themselves. The basic TypeScript listener only announces when the key is present:

```ts
app.addEventListener("toolresult", (params) => {
  const sc = params.structuredContent as { createdAt?: number } | undefined;
  if (sc && Number.isFinite(sc.createdAt)) {
    orderKey = sc.createdAt;
    keyFinalized = true;
    announce();
  }
});
```

A `toolresult` event that carries no key never reaches `announce()`, and that widget stays live when a newer copy appears. Rafael should check that his server returns `createdAt` in `structuredContent` for every result of the tool.